**As far as I know, changing a tool's schema mid-chat means editing `tools` and losing my prompt cache. Any way around that?**

There is one in beta on the Claude API. On September 22, 2026, the `inline-tools-2026-09-15` beta header made it possible to define tools inside a mid-conversation system message, meaning a system message placed partway through the conversation. Put a `tool_addition` block in that message and give it the tool's full definition:

```
tool: {"type": "tool_definition", "definition": {...}}
```

With that block you can change a tool's schema, add a new tool, or move a server tool to a newer version. The `tools` parameter stays as it is and the prompt cache isn't invalidated. The same header also covers adding and removing tools by reference.